The `Of` prefix on a field of a response union in the Anthropic Go SDK marks a primitive value. Response unions are flattened structs that gather the fields of every object variant. If the union can also contain primitive values, the SDK places fields for them alongside those object properties, starts their names with `Of`, and gives them the struct tag `json:"...,inline"`.